A travel-app developer has been scanning model replies for phrases such as "look up the weather in Paris" and guessing which function to run. She would prefer a structured signal.

Model Context Protocol (MCP) sampling defines one: `ToolUseContent`, a content block in which the assistant asks to call a tool. Four fields are required. `type` is always `"tool_use"`, `id` uniquely identifies this call, `name` says which tool to call, and `input` holds the arguments, conforming to that tool's input schema. A `_meta` field is optional.

```json
{
  "type": "tool_use",
  "id": "call_abc123",
  "name": "get_weather",
  "input": {
    "city": "Paris"
  }
}
```

Her code can read `name` and `input` directly instead of parsing prose. Note that `ToolUseContent` is deprecated as of protocol version 2026-07-28 (SEP-2577); the specification keeps it for at least twelve months.